A freelance developer builds booking sites for small fitness studios, and each site keeps its data on Neon. She has started working with Claude and wants a way to look after the backend of those sites, meaning the server-side services behind the pages that customers see.

The Neon plugin, listed in the Claude plugin marketplace, is made for this job. Its listing says that it lets users manage their Neon backend, and it names two means of doing so: the Neon agent skills and the Neon MCP Server.

To find it, she opens the Neon page of the marketplace at https://claude.com/marketplace/plugins/neon. That page carries the plugin's description, an install option and a "View source" link to the plugin source, so she can read the source before she installs it.